The `xlsx` skill is part of the Excel demo agent in Anthropic's claude-agent-sdk-demos GitHub repository, defined in `excel-demo/agent/.claude/skills/xlsx/SKILL.md`. It covers spreadsheet creation, editing and analysis for files such as .xlsx, .xlsm, .csv and .tsv. Its description names five occasions for using it: creating new spreadsheets with formulas and formatting, reading or analyzing data, modifying existing spreadsheets while preserving formulas, data analysis and visualization in spreadsheets, and recalculating formulas.